**Messages from a nightly job have no profile**

A newsletter-writing tool sends subscribers' requests to Claude with user profiles, while its nightly summarizing job sends none. To read flagged messages, the developer filled in a default profile ID whenever his lookup found nothing. Those reads all returned 404 errors.

The default is the bug. He is using the Safety Cases API on Claude Platform (beta, part of the Compliance API), which reads messages listed in a Safety Case, Anthropic's notice of flagged messages. His Enterprise Admin API key is one that can read user-profile messages, which only some keys in some organizations can do. With such a key, a message that has no user profile must be read without the `anthropic-user-profile-id` header, and a read that sends an ID returns a 404 error.

Branch per message: send the matching profile's ID when one exists, and omit the header otherwise.